**`claude mcp remove` and saved sign-ins**

*Q: Ran `claude mcp remove` on my Mac. Is the server's login definitely deleted as well?*

A: It might not be. An MCP (Model Context Protocol) server in Claude Code can have a saved sign-in, and `claude mcp remove` can't always delete it. One such situation is a locked macOS keychain. Claude Code 2.1.359 (January 5, 2027) added a warning for when the command can't delete a server's saved sign-in, so read the command's output after a removal. If the warning shows up, the saved sign-in was left in place. You can check whether your installed version is recent enough to have the warning by running `claude --version`.